**Deleting a memory store on Bedrock: are any Anthropic headers mandatory?**

The Claude API's beta Delete a Memory Store endpoint on Amazon Bedrock (`DELETE /anthropic/v1/memory_stores/{memory_store_id}`) accepts two Anthropic headers, and both are marked optional. `anthropic-version` takes a string. `anthropic-beta` takes an array of `AnthropicBeta` values. Anthropic's example request includes both of them:

```bash
-H 'anthropic-version: 2026-10-21' \
-H 'anthropic-beta: managed-agents-2026-04-01'
```

These two are separate from authentication, which the example handles with AWS Signature Version 4. Keep in mind that once the request succeeds, the store's deletion can't be reversed.